**Upgrade checklist: moving a Ruby application off deprecated Claude models**

This checklist is for applications on the Anthropic Ruby SDK that still name Claude Sonnet 4, Claude Opus 4 or Claude Opus 4.1.

- [ ] **Find the deprecated models in your code.** Sonnet 4 and Opus 4 were marked as deprecated in SDK version 1.34.0 (2026-04-14). Opus 4.1 received the same mark in 1.45.0 (2026-06-05).
- [ ] **Pick a replacement and note the release that added it.**

| Model | Added in | Date |
|---|---|---|
| `claude-opus-4-7` | 1.35.0 | 2026-04-16 |
| `claude-opus-4-8` | 1.44.0 | 2026-05-28 |
| `claude-mythos-5`, `claude-fable-5` | 1.47.0 | 2026-06-09 |
| `claude-sonnet-5` | 1.52.0 | 2026-06-30 |
| `claude-opus-5` | 1.59.0 | 2026-07-24 |

- [ ] **Review code that branches on the stop reason.** The value `model_context_window_exceeded` joined the stop reasons in 1.58.0 (2026-07-23). An upgrade to 1.59.0 for `claude-opus-5` crosses that release, so add a branch for the value.
- [ ] **Review code that handles blocks and events.** Version 1.59.0 also introduced tool addition/removal blocks and `tool_change` events.
- [ ] **Go one version further for mid-conversation tool changes.** The `mid-conversation-tool-changes-2026-07-01` beta was added in 1.60.0 (2026-08-06). The date inside the beta's name is earlier than the SDK release, so a version from early July 2026 does not include it.